**Who removed my sandbox object? The session finished a little while ago, I deleted nothing, and the pod is sitting in `Terminating`.**

On self-hosted Claude Managed Agents, that was the dispatcher, the component that starts sandboxes on Kubernetes. It deletes a session's sandbox minutes after the session ends, and from then on a lookup by session ID finds nothing.

An empty lookup doesn't mean that the code has stopped. While the pod shows `Terminating`, its code can keep running for up to 6 minutes if the node is `Ready`. If the node isn't `Ready`, there's no time limit. Another delete doesn't always shorten this, and `--force` only hides the pod, so end the pod's processes directly if you need it stopped.